**The server log says the store works. Safe to let clients back in?**

*Just restarted our Docker Compose stack for self-hosted Claude Managed Agents to enable the Files API.*

Not yet, because that is one of two checks. The first is the server's startup test of the file store:

```bash
docker compose logs cma-server | grep 'file store'
```

It should show `the file store works: the server wrote, read and deleted an object`. The second check is on the sandbox service:

```bash
docker compose logs sandbox
```

Look there for `sessions get their files under /mnt/session`. Start your clients only after both lines appear, and repeat both checks whenever you change `files.store`. The Files API is in preview on self-hosted servers.